**Q: Temporal Workers on Lambda. Can the Claude plugin help?**

Yes. The Temporal plugin in the Claude marketplace includes a skill called `temporal-serverless`, which deploys and operates Temporal Workers on serverless compute. AWS Lambda is the compute service that its description names, and the setup is driven by the Worker Controller Instance, abbreviated WCI. Both deployment and ongoing operation are within the skill's stated scope. It is meant for when the user mentions terms such as "serverless worker" or "Temporal serverless," so a request phrased with those words matches the use that the skill's description gives.